**Screenshot cost in the computer-use-best-practices quickstart**

The computer-use-best-practices quickstart, a macOS reference implementation in Anthropic's claude-quickstarts GitHub repository, describes how screenshots drive up the cost of a computer-use agent. A trajectory, meaning the running history of one task, gains a screenshot on almost every turn, and each screenshot is roughly 1,500 input tokens. After 30 turns the images alone come to about 45k tokens, which are re-sent and paid for on every API call. The demo limits this with two mechanisms: prompt caching and image pruning.